**Retries during a Resumable Messages turn**

A retry is a resend of a request that failed, and in Resumable Messages (beta) it has two consequences. The Claude API bills every request that it serves, and retries count among them. A retry can also run server tools a second time. Because a single turn may pause many times, each pause leading to another billed request, developers should set a budget for the turn and stop at their own limit.